# Glossary of terms for Claude Models on Google Cloud (Anthropic managed)

**Claude Models on Google Cloud (Anthropic managed).** The Claude API as Anthropic runs it, reached through your own Google Cloud project. Access and billing go through Google Cloud. Google Cloud has two offerings for Claude, and this is one of them.

**Anthropic organization.** Account setup creates a new one for the Google Cloud project. It stands apart from any Anthropic organization that your company had before, and a Claude Enterprise organization is no exception.

**Contact email address.** The address that you enter while setting up the new organization. Anthropic sends setup and service notices to it. If you enable HIPAA readiness, Anthropic also records the address together with your acceptance of the Business Associate Agreement (BAA).

**`claude.googleapis.com`.** The Google Cloud service that serves the API and defines its IAM (Identity and Access Management) permissions. A project that has not enabled it cannot make successful calls.

**`anthropic-managed-claude.cloudpartnerservices.goog`.** The Google Cloud Marketplace service that attributes a project's usage to your subscription. Every project that calls the API needs this service enabled alongside `claude.googleapis.com`.

**Workspace ID.** An identifier that you look up in the Claude Console. Each person who calls Claude Models on Google Cloud (Anthropic managed) needs it, so whoever opens the Claude Console should copy it and give it to the developers.